An internal platform group rebills other departments for Claude Code usage at 20% above cost, and wants the figures developers see to include that surcharge. After rollout, some laptops show the higher numbers while others print a warning and don't.

The group used `modelPricing`, the managed Claude Code setting that adjusts reported spend. Setting its `multiplier` above 1, up to 10, marks every cost figure up:

```json
{
  "modelPricing": {
    "multiplier": 1.2
  }
}
```

The key itself requires Claude Code v2.1.242 or later, but a markup requires v2.1.271 or later. Earlier versions ignore a `multiplier` above 1 with a warning and keep the rest of the setting, such as any per-model rates in `overrides`. That explains the split, and updating the older laptops to v2.1.271 or later makes the markup apply on them too.